**Q: I'd like a concrete picture. What does a marketing campaign with several agents look like on monday.com?**

An August 2026 claude.com article gives an example that runs inside a single monday.com board item. The marketer and content lead shape the brief there. A Strategist Agent built with monday Agents turns their input into a structured brief. A Landing Page Builder, running on Claude Managed Agents in the company's own environment, pulls the approved brief and generates a new variant of an existing landing page, which lands back on the item automatically. Before approval, a Brand Reviewer, also a Claude Managed Agent, checks the page against brand guidelines and legal standards and flags anything needing human attention. The marketing manager then makes one decision: publish or refine.